**Questions and answers about superpass-passport**

*What is superpass-passport?*
It is a component of Superpass, a plugin in the Claude marketplace that deals with the chips in passports and ID cards.

*Which questions does it answer?*
Its description names two. The first is where the chip is located in a passport or ID card. The second is how to hold an iPhone in order to read that chip.

*What are the answers based on?*
They draw on Superpass's own research. The description reads: "Answer where the chip is in a passport or ID card, and how to hold an iPhone to read it, from Superpass's research."

*When is it meant to be used?*
One situation that the description names is a person asking where the chip is in their passport or ID card.

*Who makes the plugin that contains it?*
The marketplace credits the Superpass plugin to a developer called "system operator".

*What does the Verified label on the Superpass listing mean?*
Verified is the plugin's developer tier. A plugin with this tier comes from a developer whose identity has been verified by Anthropic, and for Superpass that developer is system operator.